**Who reads CapIQ and Daloopa data in Anthropic's pitch-deck agent**

Read-only access to the CapIQ and Daloopa connectors goes to two leaf workers, or subordinate agents, in Anthropic's template for producing pitch decks. Their connectors match, but their tools differ in one slot. Both have `Read`; one pairs it with `Grep`, and the other pairs it with sandboxed `Bash`. The `Grep` worker is `researcher` and the `Bash` worker is `modeler`, as defined in the Pitch Agent managed-agent template in anthropics/financial-services.